Two fields are all it takes to give a Claude Managed Agents agent a model it can consult for guidance during a turn: `type` and `model`. No others exist on that object. A developer using the beta writes `{"type": "enabled", "model": "<model id>"}`, substituting the advising model's ID, and places it in the agent's `multiagent` block under the key `advisor`.